Counting commas would suggest that Anthropic's example ticket routing prompt offers Claude five categories, but it offers three. Help requests, feedback and complaints share one label, `Support, Feedback, Complaint`. The remaining two are `Order Tracking` and `Refund/Exchange`. Claude is asked to choose only from these valid intents, and markup keeps the boundaries between them clear: a label such as `<intent>Order Tracking</intent>` sits on its own line, and all three are grouped inside the `<intents>` block.